**Change request review: key set replacement and deployment upgrade**

*An illustrative review for a Keycloak realm that accepts workload authorization grants from a self-hosted Claude Managed Agents deployment.*

**Submitted plan**

1. Paste the deployment's new key set into the identity provider next week.
2. Upgrade the deployment, and inform the Keycloak administrator afterward.
3. Run the realm tests during normal agent activity.

**Comment on step 1.** A new key set goes in at once, and it goes into two places: the identity provider and the deployment's client. One more action follows. Click **Save** on that client's **Settings** tab, because otherwise a key that was removed from the set can keep working.

**Comment on step 2.** Reverse the order. Keycloak links each agent's user to the grant's `sub`, and a client profile enforces the grant's `platform` claim. If either value changes, grants fail until the identity provider links or the profile are updated. The operator should tell the administrator before the upgrade.

**Comment on step 3.** Repeating the tests after any upgrade is required, but schedule them for a time when no agent works. Three of the test changes can stop any agent: a different MCP server URL in every scope's mapper, a different **Custom audience mapping** value, and a different claim name in the executor.

**Note on the exception.** The role removal test is the one change that can't stop any agent. For each role in turn, remove only that role from the test agent's user, call a tool that needs it, and look for `did not accept` in the session's deployment log. That test is also the one to repeat whenever roles change.

**Outcome:** returned for revision.